**Reaching Claude through Microsoft Foundry or another cloud**

A team using Microsoft Foundry may wonder whether the rules about keeping history unchanged ahead of thinking blocks concern it. Foundry carries a stable listing for the feature, and so do both Claude Models on Google Cloud offerings, Anthropic managed and Google managed. Claude Platform on AWS, Amazon Bedrock, and Amazon Bedrock (bedrock-runtime) have that status too, as does the Claude API itself. The feature in question is prefix checks on thinking blocks, for Claude models with preserved thinking.